A chain of escape rooms has accumulated four codebases, and each owner has a compatibility question before adding Claude-written hints. Will it run on Bun? Does it plug into an existing .NET chat abstraction? How are requests modeled in PHP? Are there types for the Ruby booking app?

Anthropic's official client SDKs answer all four. The TypeScript SDK supports Node.js, Deno, Bun and browsers, so the Bun service is covered. The C# SDK supports .NET Standard 2.0+ and integrates with `IChatClient`, the interface that the .NET control panel already uses. The PHP SDK is built around value objects and the builder pattern. The Ruby SDK supplies Sorbet types and streaming helpers, which suit hints shown as they arrive. The packages are `@anthropic-ai/sdk` for TypeScript, `Anthropic` for C#, `anthropic-ai/sdk` for PHP and `anthropic` on RubyGems for Ruby.